Two folders sit side by side on the machine of a board-game café: one for the version its rules-explainer agent ran last month and one for today's. The owner needs to know which commands to run in which folder to go back.

A Docker Compose rollback of self-hosted Claude Managed Agents starts in the new Compose directory. Once idle sandboxes have had time to save their memory store files (2 minutes by default), stop the sandboxes and then the rest of the stack:

```bash
docker compose stop sandbox
docker compose down
```

Then start the stack in the old Compose directory:

```bash
docker compose up --build -d
```

This command waits until the server is ready. If it fails, run `docker compose logs`. A log containing `cannot downgrade` means stopping there and restoring a database backup.